Resist merging a server tool's late result into the message that contained its call. In the Claude Messages API, when Claude directly called a tool like web search and the API deferred it behind your client tools, the result arrives at the very start of the following response. Store the original response first, your `tool_result` message second, and the new response third, as distinct items in `messages` for all subsequent requests.